A systems administrator has been asked to link the plant's maintenance software to Claude and needs to know who creates the access and where the values go. For Limble's hosted MCP, the custom-connector skill in Claude for Manufacturing gives the steps. A Limble Super User generates an API key at Settings → Configuration → API Keys, and the secret is shown once. The client ID and secret are then sent as two headers:

```
Limble-Client-ID
Limble-Client-Secret
```

Their values are set in the environment the connector runs in, under these names:

```
LIMBLE_CLIENT_ID
LIMBLE_CLIENT_SECRET
```

The administrator therefore needs someone with the Super User role, and needs to capture the secret when it appears. The same skill says that credentials never enter the conversation, so neither value is pasted into the chat with Claude.